J.Crew's Style Advisor, the Claude-powered AI stylist on JCrew.com, was available for both women's and men's styles when it launched on November 12, 2026. Its availability at launch covered the U.S. Within that market, customers could use it to shop by complete outfit instead of looking for one product at a time.